The Snowflake listing in the Claude marketplace on claude.com describes the Snowflake MCP server and ends with a list headed "Tools." Two entries appear there: Cortex Agents and Cortex Search. The server they belong to can be added to Claude and is used to retrieve both structured and unstructured data from a Snowflake account.